**`Your organization's settings don't allow resuming sessions from this host or folder.`**

This message can appear when `/resume` tries to load the list of saved sessions in a Claude Desktop SSH remote session. An administrator has three checks to make. Confirm that `sshHostAllowlist`, the list of permitted SSH hosts, allows the host. Confirm that `allowedWorkspaceFolders`, which restricts workspace folders, allows the folder. Finally, confirm that the credential kind in use works on a remote host.